**Q: Can I fail a CI job when my MCP server gets slow or flaky under load, without writing code to parse the Inspector's output?**

Yes. Set thresholds on the MCP Inspector load run. Each one exits `10` on a breach, with its own envelope `code`:

| Flag | `code` |
| - | - |
| `--load-max-error-rate <fraction>` (`0` to `1`) | `load_error_rate_exceeded` |
| `--load-max-p50 <ms>` | `load_p50_exceeded` |
| `--load-max-p95 <ms>` | `load_p95_exceeded` |
| `--load-max-p99 <ms>` | `load_p99_exceeded` |
| `--load-min-throughput <n>` | `load_throughput_below` |

The latency limits apply to successful calls, and throughput is judged on `okThroughput`, the successful calls per second. This run fails if more than 1% of calls fail or p99 is above 250 ms:

```bash
mcp-inspector --cli <server> --method tools/call --tool-name search \
  --tool-arg query=mcp --load --load-requests 1000 \
  --load-max-error-rate 0.01 --load-max-p99 250
```